**One place for nonprofit research**

Marisol directs a small literacy charity. Before each funding cycle she spends evenings copying foundation names from web searches into a spreadsheet, and she never knows how many she has missed.

The Candid connector for Claude.ai fits this work. It gives Claude access to Candid's nonprofit and philanthropic data: more than 1.9 million nonprofits and foundations, expert knowledge resources, and the Philanthropy Classification System, which is Candid's taxonomy of terms. It is meant for organizational research, grant discovery, and sector analysis, so Marisol can ask for literacy funders in her state in plain language.

The integration relies on Claude's ability to use remote connectors. It is in beta with core functionality available, and it is open to users on all paid Claude plans.